**Why worktrees share Claude Code's auto memory**

A note Claude saves while you work in one git worktree is stored in the same place as notes from another worktree of that repo, and the same holds for sessions started in its subdirectories. Claude Code names the local auto memory location after the git repository, so the whole repo maps to one directory. Folders that aren't in a git repo use the project root for this purpose. The path, with `<project>` as the derived part, is:

```text
~/.claude/projects/<project>/memory/
```